A home baker with floury hands keeps her Android phone on the counter. Sometimes she wants a back-and-forth spoken chat with Claude about a recipe, and sometimes she only wants to say a question instead of typing it. She would like to do both in a language other than English.

In Claude for iOS or Android, the language setting lives under Settings > Voice and dictation, as Anthropic's Claude changelog entry of December 17, 2026 explains. From there she chooses Language under Voice mode, the feature for talking with Claude, or Language under Dictation, the feature for speaking prompts. For the recipe chat she uses the option under Voice mode, and for spoken questions the one under Dictation. A friend with an iPhone would follow the same path. As of that date, both features in languages other than English were in beta on all plans.